**Feeding the tests a believable mistake**

One hand-written bad solution can reveal a weak test suite. For a coding case in an eval of a Claude application, a developer might write a function that looks reasonable and handles the ordinary input but is knowingly incorrect on an edge case. That function then goes through the grader's tests. Rejection is the desired result. If the tests accept it, they can't be trusted to catch wrong answers, and the test-based grader is too lenient.